# Design Note: The Standards Behind MCP Authorization (2026-07-28)

Authorization in the Model Context Protocol (MCP), specification version 2026-07-28, rests on existing standards. It adopts a selected subset of their features, chosen to provide security and interoperability while staying simple. For planning purposes the ten documents can be grouped as follows.

**Core and tokens**
- OAuth 2.1 (draft-ietf-oauth-v2-1-13)
- OAuth 2.0 Bearer Token Usage (RFC 6750)
- Resource Indicators for OAuth 2.0 (RFC 8707)

**Metadata and identification**
- OAuth 2.0 Protected Resource Metadata (RFC 9728)
- OAuth 2.0 Authorization Server Metadata (RFC 8414)
- OAuth 2.0 Authorization Server Issuer Identification (RFC 9207)
- OpenID Connect Discovery 1.0

**Client registration**
- OAuth Client ID Metadata Documents (draft-ietf-oauth-client-id-metadata-document-00)
- OAuth 2.0 Dynamic Client Registration Protocol (RFC 7591)
- OpenID Connect Dynamic Client Registration 1.0

Appearing on the list does not give every standard the same weight. Three requirement levels shape our design.

OAuth 2.1 is mandatory for the authorization server, the party that issues access tokens for use at the MCP server. It MUST implement OAuth 2.1 with appropriate security measures, and those measures have to cover confidential clients and public clients alike.

Client ID Metadata Documents are recommended. Both authorization servers and MCP clients SHOULD support them.

Dynamic Client Registration (RFC 7591) is permitted but deprecated. Authorization servers and MCP clients MAY support it. The specification retains it for backwards compatibility with authorization servers that lack support for Client ID Metadata Documents.

**Decision:** our authorization server and MCP client will both implement Client ID Metadata Documents. The client will add RFC 7591 only if it has to work with an authorization server that cannot handle those documents.